Mei, chief of staff to a foundation's investment head, knows exactly how the committee likes its slides: figures on the left, a chart on the right. Her draft request says only "make a deck about the portfolio".

Anthropic's PowerPoint skill (`skill_id` `"pptx"`) can be given a slide-by-slide specification. The investment committee prompt in the Claude Cookbook notebook "Claude Skills for financial applications" states the slide count, then sets each slide's title, content and layout, and closes with an overall design instruction. An abridged version, with the data omitted:

```text
Create a 5-slide investment committee presentation:
Slide 2 - Portfolio Overview:
- Title: "Portfolio Performance Summary"
- Two-column layout:
Left - Key Metrics:
Right - Bar chart of top 5 holdings by value:
Slide 3 - Sector Allocation:
- Title: "Asset Allocation & Diversification"
- Pie chart showing:
Use professional investment presentation design.
```

The Python notebook uses `claude-sonnet-5-5`.